**Our finance lead wants spend data for Claude Enterprise. I planned to ask IT for an Admin API key and hit `/v1/organizations/cost_report`. Good plan?**

That plan won't work. The endpoint belongs to the legacy Usage and Cost API, which isn't available to Claude Enterprise (claude.ai) organizations. IT may also have no such key to hand over: a Claude Enterprise parent organization doesn't show up in Claude Console and carries no Admin API keys. For a parent organization, an Analytics API key is the only way to reach usage and cost data. Ask for that key type, then use it with the Usage and Cost Analytics API, which is in beta.